In essay mode, the bar-prep-questions skill from Anthropic's claude-for-legal law-student plugin draws the essay subject either from the student's weak areas or from the student's own choice. One limit applies in both cases: the subject is "constrained to subjects tested on the student's exam." The skill notes that the NextGen Bar Exam and the traditional UBE test materially different subjects.